A finance manager in a hurry before month end asks Claude Code to pull her wallet data into Tres Finance. She gets questions about what to collect and for which wallets, and she wonders why the job didn't just start.

The questions are deliberate. The `tres-data-collection-commit` skill in the TRES Finance plugin tells Claude to follow its steps in order and not to skip the user-selection steps. Its stated reason is that "the whole point of this skill is to capture the user's collection intent before firing the mutation". The mutation is the GraphQL call `triggerCommit`, which starts the Commit, Tres Finance's on-chain data collection.

The selection steps ask two things: whether to run full data collection or balances only, and whether to cover all wallets or specific ones. Her answers set the mutation's variables.